A workflow run's threads in Claude Managed Agents (beta) cross-post their tool calls to the session's primary thread, just as subagent threads do. Such a run belongs to the dynamic workflows feature of multiagent sessions, which suits jobs with many pieces. The client replies to each of these calls when its event arrives on the session stream, using `user.tool_confirmation` or `user.custom_tool_result`. It does not wait for an idle with `requires_action` first.